The postmortem conventions file of the "Ship Your First Managed Agent" workshop sample (`memory-seed/postmortem-conventions.md` in anthropics/cwc-workshops) opens with a rule on blame: "Blameless. Name the commit, never the person." A postmortem is the write-up produced after an incident, and under this rule it points to the code change and leaves out whoever wrote it. The file gives the form to use, "commit a1b2c3d", where the hash is only an example. Neither an author name nor an email address takes the place of that reference.